Organization settings > Billing is where a self-serve Claude Enterprise organization changes its payment method. A new organization first picks ACH bank transfer, credit card, or debit card when it is created, and it can switch among these three at any time afterward on that page. Self-serve plans are bought online and charged in USD only. Organizations upgrading from a Team plan are an exception at the start, since they begin on a credit card.